**Q:** A teammate told me Anthropic's advice is to drop profilers and let Claude handle performance work alone. Is that really what they recommend?

**A:** Your teammate has it wrong. Anthropic's October 6, 2025 article "Optimize code performance quickly" recommends using traditional profilers and AI tools together for best results, and it gives each a different job. Profilers such as Chrome DevTools or Datadog show where an application spends its time and help identify hot spots in production environments. AI tools like Claude, the article says, explain why specific code is slow and suggest concrete optimizations. In that pairing, the profiler locates the slow code and Claude addresses the cause and the fix.